**Q: I typed a prompt in Claude for Word, Claude's still working on it, and my OTEL collector shows no prompt. Broken?**

No, that is the expected timing. The Claude for M365 add-ins send each OpenTelemetry span to a custom collector when that span ends. The prompt is on the turn's root span, `agent.query`, which stays open until the turn itself ends. That happens in four cases: Claude finishes, the user presses Stop, an error ends the turn, or the user starts a new chat. A prompt therefore reaches your collector at the end of its turn, not at the moment it is submitted. Check again once Claude has finished or you have pressed Stop.